**How do I see who's in a particular Workspace through the Claude API?**

Call the List Workspace Members endpoint. It is a `GET` request to `/v1/organizations/workspaces/{workspace_id}/members`, and the Claude API reference places it among the beta organization endpoints. Each call covers a single Workspace, the one whose ID you put in the path, and returns its members one page at a time. With the host included, a request for the Workspace `wrkspc_01AbCdEfGhJkLmNpQrStUvWx` goes to:

```
GET https://api.anthropic.com/v1/organizations/workspaces/wrkspc_01AbCdEfGhJkLmNpQrStUvWx/members
```

To list the members of several Workspaces, send a separate request for each Workspace ID.